A company that already has a Claude Console account cannot reuse that account's workspace ID or API keys when it points Claude Code at Claude Platform on AWS. The reason lies in how the service is provisioned: subscribing through AWS Marketplace creates a second, separate Anthropic organization linked to the company's AWS account, and no credentials carry over between the old organization and the new one. The workspace ID and keys that Claude Code needs are those belonging to this AWS-linked organization.